**Decision guide: Claude Managed Agents or the Claude Agent SDK?**

Anthropic offers two products for running agents. The question that separates them is where the agent loop runs.

**Choose the Claude Agent SDK when the loop should run on your side.** The `claude-agent-sdk` package is a library that runs the agent loop inside your own process, on your own infrastructure.

**Choose Claude Managed Agents (CMA) when Anthropic should run it.** "Managed" means that Anthropic hosts both the agent loop and the sandbox the agent works in. If the agent needs a database such as MongoDB Atlas, the data path to that database is the only piece you host.

No separate "CMA SDK" exists. Managed Agents is a hosted REST API, and from Python you drive it through the beta surface of the standard Anthropic SDK:

- `client.beta.agents` creates agents.
- `client.beta.sessions` creates sessions.
- `client.beta.sessions.events` sends and streams events.

**Use both when the project has stages.** The two products are complementary. A typical flow prototypes locally with the Agent SDK and runs production on Managed Agents.

**If the managed agent needs a data source that requires a secret,** Anthropic recommends a host-side custom tool: a tool that the agent calls but that your application executes. This pattern keeps the secret out of the sandbox, lets the database sit in a private VPC, restricts the agent to a fixed, audited set of queries, and needs no standing server.